# Reading the customer reports: Claude Platform agents in healthcare, insurance, and banking

Anthropic's announcement that computer use, the Skills API, and the Files API were generally available carried two customer statements. Each is the customer's own account, and each concerns a different tool.

**Report one: computer use.** Computer use lets an agent operate software from screenshots. A customer whose agents "work inside healthcare and insurance systems that have no API" described its results on the new computer use tool this way: "our longest claims workflow went from 32 minutes to 13, cost per task fell about 30% across every workflow we tested, and completion hit 100%, with no changes to our prompts." The scopes differ within that sentence. The time figure refers to the longest claims workflow, while the cost figure covers every workflow the customer tested.

Separately, Anthropic stated in the same announcement that computer use was now eligible for HIPAA-regulated workloads under its BAA (business associate agreement).

**Report two: the Skills API.** This API lets developers upload their own skills, which are folders of instructions, scripts, and templates. A testimonial about Box Agent called it a straightforward way to build in specialized document creation. In its banking example, a skill holds the firm's credit methodology and approved memo format. Box Agent applies that skill to financial statements and deal documents already stored in Box and produces a source-grounded credit memo for an analyst to review. According to the testimonial, banks thereby get agents for complex workflows without having to build each one from scratch.